**Setting up and fixing problems in the vidIQ plugin**

Setup, connection or capability checks, and account or job problems all have a dedicated place in the vidIQ plugin for Claude, a plugin for researching YouTube and short-form video. One component covers five tasks in this area: connecting vidIQ MCP, checking channels and credits, troubleshooting errors, recovering jobs, and choosing a workflow. A user facing an error or a job that needs recovery would turn to that component, `vidiq-get-started`.